Under the statistical-analysis skill of Anthropic's Data Analyst plugin, Claude should always report three things with a test result. The effect size says how big the difference is, as in "Variant B improved conversion by 0.3 percentage points". The confidence interval gives the range of plausible true effects. The business impact translates the result into revenue, users or other business terms.